**Which anthropic-sdk-typescript version first handled images, PDFs and token counts**

Supplying an image or a PDF by URL became possible in Anthropic's TypeScript SDK on 2025-02-27, through the URL source blocks of version 0.38.0. Counting the tokens of a message and working with PDFs both date from 2024-11-01 and version 0.31.0. Sending an image as input to a message is the oldest of these capabilities: the SDK gained it on 2024-03-04, in version 0.15.0.